A network engineer supporting a bird-call identification agent wants to know which connections its pods attempt as they boot, port by port. Sandboxes of self-hosted Claude Managed Agents on Kubernetes run startup checks and refuse to start if a blocked address is reachable. When `egress.mode` is `closed` or `gateway`, the internet test uses `1.1.1.1` and `2606:4700:4700::1111`, each on TCP ports 53, 80 and 443. Every DNS destination, such as NodeLocal DNSCache at `169.254.20.10`, is tested on TCP port 53 only.

The two modes differ in one test. Only `closed` probes cluster DNS, meaning the servers listed in the pod's `/etc/resolv.conf`; `gateway` skips it. In all modes, the cluster's API Service and cloud metadata services are tested as well.